After a prompt has been written and a script can ask Claude for a ticket's intent, some architectural decisions remain. The team has to work out where that script sits within the greater ticket routing system, including whether the support ticket system will trigger it by webhook or whether its own code will pull the latest tickets on a schedule. Making these decisions is what proper integration of Claude-based ticket routing requires.